# Worked example: listing an agent's versions with `ant`

A developer wants the version history of a Managed Agents agent from the shell, without looking up an ID by hand. Two Anthropic CLI (`ant`) commands do it:

```sh
FIRST=$(ant beta:agents list --transform id -r --max-items 1)
ant beta:agents:versions list --agent-id "$FIRST" --transform '{version,created_at}' --format jsonl
```

The first command lists agents. Its `--transform` flag applies a GJSON path, and on a list endpoint `--transform id -r` prints one bare ID on each line, a format that also feeds directly into `xargs`. Only one ID is wanted here, so `--max-items 1` caps the result set, and no pipe to `head` is required. The `--limit` flag would not do the same job: list endpoints paginate automatically, and `--limit` sets only the server page size.

The second command passes that ID to the versions endpoint. It keeps two fields, `version` and `created_at`, and writes one JSON line per version.

Failures can be trimmed in the same manner. The `--transform-error` flag is the counterpart of `--transform` for error responses, and an invalid ID demonstrates it:

```sh
ant beta:agents retrieve --agent-id bogus --transform-error error.message -r
```

This extracts just the message from the error. Where the message lands depends on the CLI version. The request's method, URL and status are always written to stderr. From `ant` 2.17.0 the message joins them there, whereas earlier releases wrote it to stdout. On those earlier releases, a `$(...)` capture around a failing command therefore picks up the error message.